Changing a single setting after install can be blocked by one missing line. When the self-hosted Claude Managed Agents server chart on Kubernetes was installed without the release version in its values, the first install goes through, yet any later `helm upgrade` is refused. A new install's `cma-server-values.yaml` holds `earlierNames: false`, `image.registry` (the `REGISTRY` used for the image builds), `database.url`, and an `environments` entry with `name: default` and `namespace: cma`. It also needs a top-level line that matches the image `TAG`, for example `release: 1.2.3`.